For automatic enforcement of code quality and security inside the agent coding loop, where Claude writes and edits code, the Claude plugin marketplace carries a plugin from SonarSource. It enforces SonarQube's quality and security standards on that work and shares the product's name: the plugin is called SonarQube, and SonarSource is listed as its maker.